**Q: Need a different compaction threshold in Claude Code for a single run. Our managed settings set one already. Options?**

Start Claude Code with the `--autocompact` flag:

```bash
claude --autocompact 500k
```

The size you pass becomes the auto-compact window for that launch, so it decides how full the context gets before compaction. It overrides a window from any settings scope, managed settings included, and your saved setting is left untouched.

Two limits remain. Claude Code caps the size at the model's context window, and a `CLAUDE_CODE_AUTO_COMPACT_WINDOW` environment variable takes precedence over the flag unless Claude Code ignores the variable's value as unusable.